In the root-cause-capa skill of Claude for Manufacturing, a candidate causal chain is a proposed explanation of a defect, built from links. Every link carries its own evidence for and its own evidence against. The chains are ranked by evidential strength, and each one names the test that would confirm it or kill it.
The result is an ordered set of candidates rather than one verdict.